**Provenance reason `cmek_key_revoked`**

`cmek_key_revoked` is a reserved `provenance.reason` in Compliance API local session transcripts (Claude Enterprise, sessions on users' machines). It is meant for content encrypted under the organization's customer-managed encryption key when that key is unavailable, for example revoked. The local session messages endpoint does not currently return it, because an unusable key produces 503 Service Unavailable instead. Clients should still handle the value for forward compatibility.